Bringing an existing design system into the integrated version of Claude Design can't be undone. The user first moves the system from the Artifacts page in Claude, then selects "Finish setting up," at which point Claude reorganizes the files for preview and editing. The design system ends up as an artifact available to Claude in any conversation, Claude Code included. Anthropic's revamped feature for this is called Design Systems, and users manage it under Settings > Design Systems.